# When Claude acts and when it checks: behavior in Claude Code 2.1.345

An agentic coding tool has to choose repeatedly between going ahead and stopping for approval. Claude Code 2.1.345 moved that line in both directions.

Some changes gave Claude more room. In plan mode, Claude now decides for itself whether to use the Explore and Plan agents, and it suggests plan mode only when the right approach is unclear. Auto memory regained an earlier ability: Claude can again act on a go-ahead that the user asked it to remember, such as "always push after you commit", without asking each time. Computer use on macOS had a similar restoration. When the user types a new prompt, Claude can again use the apps that the user allowed in the last 24 hours.

Other changes added checks. Once Claude asks the user a question, the other actions that it had planned in the same reply no longer run. Claude decides again after it has the answer.

Auto mode, one of the permission modes, became stricter in two ways. The first concerns whose approval counts. Auto mode ignores approvals that come from the hooks of skills, commands and agents, while hooks in the user's settings and in plugins can still approve. The second concerns the sandbox. A Bash command that runs in the sandbox is now checked like any other command, so the setting `sandbox.autoAllowBashIfSandboxed` no longer approves it in auto mode. An ask rule that covers all of `Bash` also asks for sandboxed commands.